Notebook structure, code linting, links, and code and model usage are all examined automatically in Claude Cookbooks, and for maintainers notebook execution is tested as well. Linting is handled by ruff, while Claude does the review of code and of model usage. The system running these checks is the set of GitHub Actions workflows that forms the CI/CD of the anthropics/claude-cookbooks repository.